Owen owns the billing specialist inside his company's support agent, and he wrote a test set just for it. He worries the tests become useless once billing is absorbed into the main agent.

The Baseline step of Anthropic's single-agent-loop-kit says to keep per-subagent evals. In the kit, a "fold" turns a subagent into a skill and tools in the main agent. After a fold, the old eval becomes the skill's own eval and is pointed at the main agent.

Two related finds get their own handling. Tags or groups inside one shared eval set are each treated as that subagent's slice and read on their own after the fold. A dataset with no runner is noted, and a runner is built for it only if it would become part of the main metric.